Why does TypeScript refuse to read the text of the first block in a Claude API reply? Code that grabs element zero of the response content and asks for `.text` skips a required check. The fix is to test the block's `.type` first, and inside that branch `.text` becomes accessible. The check is needed because the Claude API TypeScript SDK types `response.content` as an array of a discriminated union, `ContentBlock[]`.

```typescript
// TypeScript error: response.content[0].text
const block = response.content[0];
if (block.type === "text") {
  console.log(block.text);
}
```